**Postmortem: hiding thinking did not reduce our Claude Opus 5.5 spend**

**Summary.** Our research assistant runs on Claude Opus 5.5 through the Claude API with thinking, the reasoning that Claude does ahead of its answer. To save money we changed the `display` value so that responses stopped showing thinking text. Spend stayed where it was.

**Root cause.** We assumed that unseen tokens are free. Thinking is billed as output whether or not the response shows it, and the bill is equal for every `display` value. Dropping the summary could not help either, since writing it carries no charge.

**Evidence.** A typical request has a 2,000-token prompt, 3,000 tokens of thinking and a 500-token answer. At $4 per million input tokens and $20 per million output tokens (USD), the prompt costs $0.008, the answer $0.01 and the thinking $0.06. Thinking is the biggest item, and its 3,000 tokens come back as input on the next turn along with the prompt and the answer.

**Missed signal.** We never read `usage.output_tokens_details.thinking_tokens`. It states how much of the billed `usage.output_tokens` went to thinking and is already contained in that total.

**Options reviewed.** Five controls do affect thinking spend: lower effort, prompt caching, thinking block clearing, `max_tokens`, and a task budget. Of the last two, `max_tokens` is a hard limit on thinking and text together, and a task budget is only a target.

**Action.** We are testing a lower effort level, at which Claude thinks less often and more briefly. Hard tasks can lose quality, so the levels will be compared on our own prompts before any change ships.